A technical founder who wants an agent running on Claude Managed Agents, whether as an internal worker, a customer-facing agent or one part of their own product, can work through the build inside Claude Code. The process starts with an interview, produces a build kit, launches the agent, evaluates it and iterates. A scheduled deployment comes last, and only for agents that should run on a clock, since one-off jobs are covered too. The skill that runs this process is launch-your-agent, from the GitHub repository anthropics/launch-your-agent.